The zoom-apps-sdk skill, part of the partner-built Zoom plugin in the anthropics/knowledge-work-plugins GitHub repository, lists four Zoom Apps SDK methods that read context. `getMeetingContext()` returns the meeting ID, topic and status. `getUserContext()` returns the user's name, role and participant ID. `getRunningContext()` returns the current running context, meaning the Zoom surface where the app is running, such as `inMeeting` or `inMainClient`. `getMeetingParticipants()` lists the participants. All four belong to `@zoom/appssdk`, the SDK for web apps that run inside the Zoom client.